**Where declined requests go in an eval**

A pest-control company is testing a technician assistant on the Claude API. In a few test cases the response declines the request, and the developer is torn between two options: log those as errors and drop them, or score them 0 alongside the wrong answers.

Neither option fits. In an eval, a refusal is a graded outcome and not an error, so it does not belong in `errors.jsonl`, the sidecar file for attempts that never produced scorable output. It also should not be summed with the zeros from incorrect answers. Record refusals as a metric of their own.

The report then shows two separate numbers: cases lost because the response declined, and cases lost because the termite-treatment advice was wrong. Refusal-zeros and capability-zeros can be compared between prompt versions independently.